**Budget hit halfway through a document review**

Picture a Claude Managed Agents (beta) agent whose workflow run, the background execution of a program it wrote, is reviewing hundreds of documents when the session's budget is used up. The run pauses rather than ending, and a higher budget, or no budget at all, lets it continue unless an interrupt had paused it as well. This paused state is called idle. It sits beside running, where a run normally begins, and ended. A run launched after the budget was already reached is idle from the outset.